**A pairing session on Linked billing error handling**

Two engineers were writing the "Reconnect" button for a product that uses Linked billing, the Claude API beta that bills requests to a customer's Claude organization through a connection to one of the product's user profiles.

"When the customer clicks, we make the pushed authorization request and then send the browser to the approval page," said Ines. "What if that first request errors?"

"Then the browser isn't redirected," Tomas said. "The redirect happens only after it succeeds."

"Next, the code exchange, where we trade the approval code for tokens. I assumed reconnecting always gives us a new token."

"It does for a connection with just `billing:attribution`. Approve that scope a second time and the connection ID stays while a new access token comes back for us to store. A connection with `billing:attribution offline_access` behaves differently: the same scopes again get `invalid_grant`, and the connection isn't touched."

"So how do those customers get new OAuth tokens?"

"We unlink them and ask them to link again."

Ines pointed at the last branch. "A 5xx. Can't we treat that as nothing having happened?"

"Not when the approval changed scopes. The earlier connection might already be gone, and then whatever we bill to that customer is refused until some new exchange goes through."

"And the way out?"

"Two steps, in order. Send the customer to approve the new scopes once more. If that exchange comes back with `invalid_grant`, fall back to unlinking and linking again."

Ines added a reminder to the ticket that Claude Platform OAuth is prerelease software whose behavior can change during the beta.